Two product teams merged, and Yuki was told that her published Claude Code plugin must take the new product's identifier. A different visible label wouldn't satisfy the request. Dozens of coworkers already have the plugin installed under the old identifier.

Normally a published plugin's `name` should never change, and `displayName` is the field for a new label. Each install is recorded under the old name, so a bare rename leaves existing users failing with this error:

```
Plugin "<name>" not found in marketplace
```

When a rename is unavoidable, Claude Code provides the `renames` map in the marketplace file, `.claude-plugin/marketplace.json`, which is the JSON catalog that lists the plugin. Yuki adds a `renames` entry for her plugin, and existing installs migrate to the new name instead of failing.